**Q: I'm new to this, so checking an assumption: the worker in the sandbox has to authenticate somehow, so it must get a copy of my environment key in the OpenShell demo?**

It doesn't. In the OpenShell demo for Claude Managed Agents in the anthropics/claude-quickstarts repository, the environment key, which is the credential the host uses to poll the self-hosted environment for sessions, never enters a sandbox. Each worker (`ant beta:worker run`, running inside the session's NVIDIA OpenShell sandbox) receives the token for its own session instead. That session token is piped to the worker over stdin.